**Q: How do I look up everything one specific person has scheduled on self-hosted Claude Managed Agents? I plan to archive whatever comes back.**

As an administrator, look up the person's subject in your identity provider. It is their `sub` claim, unless you set `subject_claim` to another claim. Percent-encode it and pass it in this query parameter when listing scheduled deployments:

```
created_by_ids[]=<percent-encoded subject>
```

Send both betas with the request:

```
managed-agents-2026-04-01
self-hosted-2026-12-01
```

Without both, the server lists everyone's scheduled deployments. For that reason, don't archive the results blindly. Check that each one names the person as its creator, then archive the ones that do.